**Q: We run Claude on Google Cloud. Can we switch effort partway through a conversation there, and is the header different?**

You can, and the header is the same one the Claude API uses: `mid-conversation-output-config-2026-07-01`. Per-message effort reached Google Cloud on September 3, 2026, two days after it opened on the Claude API, and it was still in beta. The supported models on Google Cloud were Claude Fable 5.1, Claude Mythos 5.1, and Claude Opus 5.

The feature lets you change effort for later turns while preserving the prompt cache. Send the beta header, then place a `role: "system"` message with `output_config.effort` inside `messages` at the point where the new effort should begin.